Registration order and object lifetime are the two things to examine when delegate callbacks go missing in a macOS app using the Zoom Meeting SDK. A developer should make sure delegate and controller registration comes ahead of any feature usage, and should hold strong references to coordinator and service objects through the lifecycle of the session. The Zoom plugin for Claude (`partner-built/zoom-plugin` in anthropics/knowledge-work-plugins) files both points under "Delegate callback gaps" in its macOS troubleshooting guide.